Customer-style metering is how Anthropic priced Claude runs on its SWE-bench Pro subset. Each request was split into two parts: the prior prompt, counted as a cache read, and the new tokens, counted as a 5-minute cache write. Cache reads and writes are the prompt caching charges on Claude Platform. The token counts came from the runs' own usage records, and Anthropic checked the pricing against a customer ledger.